**Retrospective: a form-filling Skill whose instructions were one paragraph**

*Scenario.* Imagine an Agent Skill whose `SKILL.md` (its main instruction file) describes PDF form filling in a single paragraph that mentions four scripts. A run produces a filled PDF, and the validation script was never executed.

*Cause.* The paragraph gave no firm order and no gate before filling. Complex operations in a Skill should be broken into clear, sequential steps, because explicit steps stop Claude from skipping critical validation.

*Remedy.* Rewrite the instructions along the lines of Anthropic's five-step example:

1. Run `python scripts/analyze_form.py input.pdf`. It extracts the form fields and their locations and saves them to `fields.json`.
2. Edit `fields.json`, adding a value for every field.
3. Run `python scripts/validate_fields.py fields.json`. Any validation errors must be fixed before moving on.
4. Run `python scripts/fill_form.py input.pdf fields.json output.pdf`.
5. Run `python scripts/verify_output.py output.pdf`.

Anthropic's examples open with a checklist and then give every step a bold heading with instructions beneath it:

```markdown
**Step 3: Validate mapping**

Run: `python scripts/validate_fields.py fields.json`

Fix any validation errors before continuing.
```

*Failure path.* The original paragraph also never said what to do when the output was wrong. A workflow can close with a verification step that names where to resume. The PDF example ends with "If verification fails, return to Step 2," which sends Claude back to the field mapping. Anthropic's research synthesis workflow does something similar with "If citations are incomplete, return to Step 3," its step for cross-referencing claims.